**Questions about proving a back end's identity in Claude Platform OAuth**

These answers apply to Claude Platform OAuth, which is in beta and might not be suitable for production use.

**What does my back end present to `auth.claude.com`?**
It presents a client assertion: a short-lived JWT that authenticates your OAuth app, the registration that identifies your product. This is JWT client authentication (RFC 7523). A confidential client can instead send `client_secret` in the request body, in place of `client_assertion_type` and `client_assertion`.

**Which endpoints expect it?**
Three of them do: the pushed authorization request (PAR) endpoint, the token endpoint, and the revocation endpoint. The `client_id` is required alongside the assertion.

**Does my app sign the assertion itself?**
No. Your identity provider signs it, and your back end only sends it.

**Can Anthropic act as that identity provider?**
Never. The identity provider runs in your own infrastructure. It has two jobs: signing short-lived JWTs for your back end, and publishing its public keys as a JSON Web Key Set (JWKS).

**Why would Anthropic accept a JWT signed with my keys?**
Your organization registers the identity provider in the Claude Console, through the feature called Workload Identity Federation. That registration exists so that Anthropic accepts JWTs your keys have signed.

**Where does a service account come in?**
A service account is a non-human account inside your Claude organization, which is your company's organization account with Anthropic. One of them has a named role: to bill a customer, your back end authenticates as the app's operator service account.

**How do I find out why an assertion was refused?**
For an `invalid_client` error from the PAR or token endpoint, your app's **Client authentication history** in the Claude Console says which check failed. That history doesn't record the revocation endpoint.